# How to create a Claude Code mod and load it locally

These steps produce a minimal Claude Code mod, a plugin with three files: a manifest, a `hooks.json` pointing to your code, and the JavaScript code file.

**1. Make the directories.** Create `hello-tabs`, with `.claude-plugin` and `hooks` inside it.

**2. Write the manifest** at `hello-tabs/.claude-plugin/plugin.json`:

```json
{
  "name": "hello-tabs",
  "version": "0.1.0",
  "description": "Opens a pane with two tabs and a counter",
  "author": { "name": "Your Name" }
}
```

**3. Name the entry point** in `hello-tabs/hooks/hooks.json`:

```json
{
  "modules": ["./register.js"]
}
```

**4. Export `register(on)`** from `hello-tabs/hooks/register.js`. Each call to `on` attaches a hook to an event. The event name comes first, an optional filter comes second, and the hook function comes last.

```javascript
export function register(on) {
  on('session.start', async ($, e, next) => {
    await $.command.register({ name: 'hello-tabs', description: 'Open the hello-tabs pane' })
    return next(e)
  })

  on('command.run', { command: 'hello-tabs' }, async ($) => {
    await $.ui.open({ id: 'hello-tabs', title: 'Hello tabs', focus: true, closeOnEscape: true })
    return {}
  })
}
```

The `session.start` hook runs before your first prompt and once more after each reload. Here it adds the `/hello-tabs` slash command and ends with `return next(e)`. It is also the place to load any state an earlier session saved. The second hook carries the filter `{ command: 'hello-tabs' }`, so it runs when you type that command.

**5. Load it.** From your shell, pass the mod's directory to Claude Code:

```
claude --plugin-dir ./hello-tabs
```

Then run `/hello-tabs` at the Claude Code prompt. The pane stays empty until you add a `ui.render` hook filtered on `{ component: 'Pane' }` to supply its content.